**Q: Claude charted my sales by year, but I need months. Do I have to start a new conversation and explain everything again?**

Stay in the same conversation. Claude can update or rebuild a custom visual, meaning a chart, diagram or interactive element that it generated inline, as the discussion continues. Ask for the change the same way you would ask for a revision to text. In your case, type "make the chart show monthly instead of yearly." For a side-by-side comparison, you might say "add a third option to the comparison." Custom visuals are in beta and available to all Claude users on web and desktop, in both chat and Cowork.